**Can my follow-up request contain just the tool output?**

*Claude called my tool through the Messages API and I've run it. I figured I could send only the result, since Claude already saw the question and the tool definition. Right?*

The second request repeats the whole first request and then extends it. Send `model`, `max_tokens`, `tools` and the original user message again, and append two messages. The `messages` array ends up in this order:

1. The original `user` message with the question.
2. An `assistant` message whose `content` is the content of Claude's first response, including its `tool_use` block (the tool call) and any thinking block.
3. A `user` message carrying the tool's output in a `tool_result` block.

For a single tool call, `messages` therefore goes from one entry to three.